The kiosk-style browser behind a utility company's outage-map agent can click and type, but it can't press a mouse button and release it later, or keep a key held down. So far the developer has written empty handlers that report success for those actions.

Claude's browser use tool lets the application withhold such member tools (the toolset's individual actions) by setting `enabled` to `false` in `configs`:

```json
{
  "type": "browser_toolset_20260801",
  "configs": {
    "left_mouse_down": { "enabled": false },
    "left_mouse_up": { "enabled": false },
    "hold_key": { "enabled": false }
  }
}
```

All three disappear from the definition Claude receives, and unlisted members keep their defaults. Disabling doesn't guarantee that Claude never names one of them, however. The executor, meaning the application code that runs browser calls, still needs a path for these names, and that path should answer with an error result in place of the fake success.